A visitor may open a Claude artifact and find little or nothing in it when most of its content is saved information and the visitor isn't signed in. Signing in to Claude lets an outsider read that information, though not modify it. For outsiders and signed-out visitors alike, comments are hidden and can't be added, and anything relying on Claude or connected apps is inactive. Everyone except the owner counts as an outsider on Pro, Max, and Ultra plans. These restrictions come with the "Anyone with the link" sharing option.